**Why a model upgrade is the more expensive first move**

Switching to a larger model makes each later request cost more. Editing a prompt takes minutes, and the effect can be checked immediately against the same eval cases. For that reason, when a model's eval score lands under the accuracy floor (the lowest score you accept before putting a model to use), the failures should be read and the prompt repaired before any money goes to a bigger model. This prompt-first order is what the Introduction to Evals course on Claude Academy recommends.